While browsing a shared machine, a systems administrator notices large text and spreadsheet-style files sitting beside a database that seems to hold the same data. He wonders whether a cleanup step failed.

Nothing failed. The fraud-detection skill in Anthropic's anthropics/healthcare repository keeps its raw reference files, such as CSVs and unzipped TXTs, on disk alongside `reference.duckdb`, the DuckDB file that holds the reference tables. The skill never deletes them, because they serve as the audit trail for what was loaded.

Nothing depends on these raw files. Detectors, the skill's deterministic claims checks, read from DuckDB instead. The Discovery and Synthesize agents may grep the raw files, but they can also inspect the DuckDB tables. One separate case exists in `fetch-reference.js`: for `cms-catalog` downloads, the temporary CSV is deleted after it is ingested.